A community theatre's box-office agent should post nightly ticket totals to Slack. The developer stored the secret part of an incoming-webhook URL with the agent's other secrets, and the posts never arrive.

The cause is how `environment_variable` credentials in a Claude Managed Agents vault work. Code in the sandbox finds only an opaque placeholder in the variable named by `secret_name`. The real value replaces it at egress, as the request leaves, and only on requests to the credential's allowed hosts. Substitution covers headers and body and never the URL path, so a path-secret endpoint such as a Slack incoming webhook can't be vaulted.

Header-based auth solves it: vault a Slack bot token and send it in `Authorization` to `chat.postMessage`. Allow only trusted hosts, because responses reach the sandbox unredacted and an endpoint that echoes request headers would reveal the secret.